Text typed into certain Claude Enterprise searches might end up in logs that your customer-managed encryption key (CMEK) doesn't cover. The reason is that the terms travel as part of the request URL. Typing a project's name to locate it is one example. The searches that behave this way include the boxes that look up projects, artifacts, members, and similar items by name, whether used on the web or in the apps.